Helping a large language model tell system instructions apart from user input is one way to defend an AI agent against manipulation. An organization that has already defined a schema for its inputs can use that known schema to mark the distinction, with user input handled as less trustworthy. The name for this technique in Anthropic's guide "Zero Trust for AI agents" is spotlighting.